# Enterprise Admin Console changes and approval prompts

The Enterprise Admin Console and a bootstrap server are places from which administrators can change a tool's policy or the plugin server lists for Claude Desktop on 3P. Following such a change, users can see the approval prompt for plugin MCP server tools again until the app restarts. This can happen even for a tool whose permission is `"allow"`.